The per-organization RPM (requests per minute) limits of Claude Managed Agents (beta) cover four resources: Agents, Sessions, Vaults and Environments. For the first three, the limits are 300 RPM for create operations and 600 RPM for everything else, and Environments have 60 RPM with 5 concurrent. The Claude API's Files and Skills endpoints aren't in any of these groups. They use the standard tier-based rate limits.